**`read_resource` as a building block**

`read_resource`, the function in a Model Context Protocol (MCP) client that fetches a resource from an MCP server by URI, is meant to be used by other parts of the application. Components can call it to fetch document contents, to list available resources, or to integrate resource data into prompts. In a Python client its signature looks like this:

```python
async def read_resource(self, uri: str) -> Any:
```